**`resumption` enabled doesn't guarantee a token in a batch**

Enabling `resumption`, the field for the Resumable Messages beta, doesn't mean that every early stop in a Claude Message Batch comes with a resumption token, the value that continues a paused turn. A request can stop early and return none. Refusals are the definite case: a refusal in a batch never includes a resumption token, so a refused batch request is retried rather than resumed with a token.